**Q: Does every difference found in a reconciliation need a journal entry?**

No. The reconciliation skill in Anthropic's finance plugin sorts these differences, called reconciling items, into three categories, and only one is defined by needing an entry. Category 1, Timing Differences, holds items that arise from normal processing timing and will clear without action. Category 2, Adjustments Required, holds the items that need a journal entry to correct them. Category 3, Requires Investigation, is for items that cannot be immediately explained, and its action is to investigate the root cause, document findings and escalate if unresolved.